**`ANTHROPIC_CUSTOM_HEADERS`, `CLAUDE_CODE_EXTRA_BODY`, and `CLAUDE_CODE_EXTRA_METADATA`**

These three environment variables are required in the `env` block of Claude Code's managed settings for Claude for Government (early access), and each must be an empty string. Setting them empty at the managed level means that neither a user's settings file nor a repository's settings file can change them.

```json
"ANTHROPIC_CUSTOM_HEADERS": "",
"CLAUDE_CODE_EXTRA_BODY": "",
"CLAUDE_CODE_EXTRA_METADATA": ""
```